Having heard that Claude can hold a chat on the server between turns, a developer on a ski-resort concierge app sets aside a day to integrate a new URL and write a parser for a new response format. Neither is needed.

The feature is message threads (beta), and it lives on the endpoint the app already calls, `POST /v1/messages`. Two things are added. One is a header:

```
anthropic-beta: message-threads-2026-08-12
```

The other is a single request field, `thread`, which on the opening request is:

```json
"thread": {"type": "create"}
```

Claude's answer comes back as the usual message, so the existing code that displays lift times and dinner suggestions keeps working. The header belongs on every request of the thread, follow-ups included, and not only on the one that opens it. Follow-ups set `"type": "continue"` and name the previous response's `id` in `previous_message_id`.